The `inference_geo` parameter is the Claude API's data residency control, introduced on February 5, 2026. It lets you specify where model inference runs. One available option is US-only inference, which is billed at 1.1x pricing for models released after February 1, 2026. That release-date condition defines which models the 1.1x figure applies to.